An hour after handing a large refactor to Claude Code, Malik is on a train and remembers that one module should stay untouched. He started the job from the Code tab in Claude Desktop as a cloud session, the kind that keeps running when the app is closed, and his desktop computer is back at the office.

A cloud session doesn't have to be left alone until it finishes. Malik can check back whenever he likes, see how far Claude has got, and steer it in a different direction.

Claude Desktop is also not the only window onto the work. Cloud sessions can be monitored from claude.ai/code and from the Claude mobile app, so he can follow progress in a browser or on his phone before he reaches his desk.